`Anthropic base URL` is a line on the **Status** tab, the tab that opens when you run `/status` in a Claude Code session. Claude Code shows it only when a gateway address is set. Its absence means Claude Code isn't pointed at the LLM gateway, the proxy your organization runs between Claude Code and the model provider, and you can then configure the address yourself.